The "Required" toggle is an optional setting that an owner can turn on while creating a project tag, the Claude Enterprise beta feature that labels projects with codes like `CC-1042` for spend reporting. It makes users set a value for that tag on new projects. The requirement applies only to new projects created on the web. Existing projects aren't affected by a required tag, so a project that was created earlier isn't forced to take a value.